Annual reports for dozens of small charities come out of one consultancy's bulk pipeline. Some drafts need several rounds to finish, and a staff member currently pastes the partial text back in by hand.

That chore can be automated with the Message Batches API and Resumable Messages, a Claude API beta (header `resumption-2026-10-08` on each batch, `"resumption": {"type": "enabled"}` in each request's `params`). The cycle runs like this:

1. Wait until the batch ends.
2. In each `succeeded` result's message, look in `stop_details` for `resumption` with `type` `available`.
3. Promptly create a new batch that sends the `token` back, unstreamed, ending with one `assistant` message that holds the turn's `content` blocks so far. Omit that message if no block is complete.
4. Check the new results the same way, and repeat until the turn ends.

A request can also stop early with no token, which needs separate handling.